Keep-tail compaction on the Claude API (beta) involves a trade-off in the size of the tail, meaning the recent turns resent verbatim after the summary. Those turns are not shortened at all, so Claude receives them at full length. Each additional turn that is kept reduces the room the compaction frees, since only the older messages are replaced by a summary.